**HTTP 401 for a refused model in Claude for Outlook**

A 401 error in Claude for Outlook starts with "Your organization's gateway didn't allow this request (HTTP 401)." on an LLM gateway, or "Your organization's Foundry setup didn't allow this request (HTTP 401)." on a Microsoft Foundry connection. It can appear when the model ID that Outlook sent is refused, because some gateways return 401 when a key or team isn't allowed to call the model. Logging out doesn't help in that case, and it deletes saved Outlook conversations.